**All requests succeed, so is the move finished?**

Not necessarily. After pointing Messages API code at `claude-opus-5-6`, a run with zero 400 errors proves only that the API accepted the requests. Summaries of reasoning may now show up later, a compaction summary may be cut short, an agent may lose tool results with no warning from context editing, and a reply may hold no text. Depending on your previous model, effort can run lower, and token counts and image limits can differ. Review these Claude Opus 5.6 changes separately from the ones that return errors.